# Launch Checklist: Mid-Conversation Tool Changes (Beta)

Mid-conversation tool changes let an application add and remove Claude's tools between turns, using `tool_addition` and `tool_removal` blocks, while the cached prompt prefix survives. Check four things before shipping.

**1. Is the model supported?**

| Family | Supported versions |
|---|---|
| Opus | Claude Opus 4.8, Claude Opus 5, Claude Opus 5.5, Claude Opus 5.6 |
| Fable | Claude Fable 5, Claude Fable 5.1, Claude Fable 5.2 |
| Mythos | Claude Mythos 5, Claude Mythos 5.1, Claude Mythos 5.2 |
| Sonnet | Claude Sonnet 5.5, Claude Sonnet 5.6 |
| Haiku | Claude Haiku 5.5 |

Claude Sonnet 5 is excluded.

**2. Is a beta header set?** One of two is required. `inline-tools-2026-09-15` accepts tools by value (a full definition) or by reference (a name in a `tool_reference`). `mid-conversation-tool-changes-2026-07-01` accepts references only.

**3. Does the header match the platform?** Bedrock Mantle and Vertex offer only `mid-conversation-tool-changes-2026-07-01`. On the Claude API, Claude Platform on AWS, Claude Models on Google Cloud (Anthropic managed) and Microsoft Foundry, `inline-tools-2026-09-15` covers the feature, and a `tool_addition` there may hold a complete definition in place of a `tool_reference`. During the beta, the computer use and browser use tools cannot be defined that way, so declare them in `tools` and add them by reference.

**4. Are initially hidden tools deferred?** A tool that should appear later by reference is declared in `tools[]` from the start, as in this Python entry:

```python
{"name": "export_report", "description": "Export the finished report",
 "input_schema": {"type": "object", "properties": {"title": {"type": "string"}}},
 "defer_loading": True}
```

The flag makes the tool known to the request without loading it into the model's context. It loads once a `tool_addition` surfaces it.